**Worked example: which commands trip hookify's `block-dangerous-rm` rule?**

The hookify plugin (GitHub repository anthropics/claude-plugins-official) ships an example rule for blocking dangerous `rm -rf` commands. The rule is named `block-dangerous-rm` and lives in `plugins/hookify/examples/dangerous-rm.local.md`. Three of its settings decide how it behaves:

```yaml
event: bash
pattern: rm\s+-rf
action: block
```

The rule watches `bash` events. Its pattern is a regular expression with three pieces: the literal text `rm`, then `\s+`, meaning one or more whitespace characters, and finally the literal text `-rf`.

Three candidate commands show how the pattern reads:

1. `rm -rf /tmp/test` contains `rm`, one space and `-rf`, so the pattern matches.
2. `rm   -rf /tmp/test`, with three spaces, also matches, because `\s+` accepts any run of whitespace that is at least one character long.
3. `rm /tmp/test` has no `-rf` after the whitespace, so the pattern does not match.

In the first two cases the rule's action, `block`, applies, and the markdown body of the rule file is shown as the message:

```markdown
⚠️ **Dangerous rm command detected!**

This command could delete important files. Please:
- Verify the path is correct
- Consider using a safer approach
- Make sure you have backups
```

That text sits below the file's YAML frontmatter. It names the danger, which is losing important files, and then asks the reader to do three things: verify the path, consider a safer approach, and make sure backups are in place.